**I'm new to the Zoom Video SDK on Linux and I'm writing a switch statement for recording state. I assumed there are just start, stop and pause. Is that everything?**

No, there are two more. The `RecordingStatus` enum in the Zoom Video SDK for Linux has five values, according to the Linux API reference in the Zoom plugin of Anthropic's knowledge-work-plugins repository:

```cpp
enum RecordingStatus {
    Recording_Start,
    Recording_Stop,
    Recording_Pause,
    Recording_Connecting,
    Recording_DiskFull
};
```

Your three cases match `Recording_Start`, `Recording_Stop` and `Recording_Pause`. A switch that covers the whole enum also needs cases for `Recording_Connecting` and `Recording_DiskFull`. Note the naming: the values begin with `Recording_`, without the `ZoomVideoSDK` prefix that enums such as `ZoomVideoSDKResolution` put on their values.